Some return requests come with a condition attached, as when a customer says "send it back if my other order is late". The order of work for the support agent of Tamberwick Home, a made-up company, is to resolve the condition first by using the right tool, and only afterward to act on what it found. Here the agent would find out whether the other order is late before doing anything about the return. The rule is written in the `returns` skill of the support desk example in Anthropic's GitHub repository anthropics/single-agent-loop-kit.